A network administrator at a manufacturing plant is preparing laptops on a tightly filtered network. Engineers want to attach sensor spreadsheets in Chat in Claude Desktop on third-party (3P) and have Claude compute on them, and she needs to know what must be present on each machine.

The feature in question is advanced file analysis, which lets Claude run code against attached files inside an isolated local virtual machine (VM). Running it requires the sandbox VM bundle. The app downloads that bundle from Anthropic, unless the administrator deployed the offline installer.

That leaves her two paths. She can let the laptops download the sandbox VM bundle from Anthropic, or she can deploy the offline installer, in which case the app doesn't download it.